**Q: Does the React Spectrum (S2) plugin for Claude get its material from the docs at react-spectrum.adobe.com?**

Yes. The Claude marketplace listing for React Spectrum (S2) says that the plugin uses the React Spectrum documentation content available at https://react-spectrum.adobe.com. React Spectrum is Adobe's component library, and the plugin is meant for building apps with it. The plugin's tools are for browsing the React Spectrum (S2) documentation: they list and read pages, search for available icons and illustrations, and look up available styling token values. The address https://react-spectrum.adobe.com is the one the listing names for the documentation content that the plugin uses.